# Troubleshooting Claude Code under the sandbox runtime

These entries concern sessions started with `srt claude` through `@anthropic-ai/sandbox-runtime`, a beta research preview that wraps the whole Claude Code process in OS-level isolation.

## The runtime will not start

Check the settings file. An empty, unreadable, or invalid file stops the launch, whether it is `~/.srt-settings.json` or one supplied with `--settings`. A `--settings` path that points to a nonexistent file also stops it.

## It starts, but there is no network and the project is not writable

A missing `~/.srt-settings.json` with no `--settings` flag does not block startup. The runtime falls back to blocking the network and allowing writes only to built-in paths such as `/tmp/claude`, `~/.npm/_logs`, and `~/.claude/debug`. Confirm that your file exists, since a clean start says nothing about whether your settings loaded.

## OAuth sign-in or token refresh fails

Both require `claude.ai` and `platform.claude.com` among the allowed domains, alongside `api.anthropic.com` or your configured provider's endpoint.

## WebFetch has trouble on a third-party provider

The WebFetch domain safety check calls `api.anthropic.com` by default even when another provider serves the model. Keep that domain allowed, or set `skipWebFetchPreflight: true` so the check does not call it.

## Write grants stop applying after a restart on Linux or WSL2

There the runtime honors write grants only for paths that exist, and restarting can empty `/tmp`. Recreate the paths after each restart, as well as before the first launch:

```bash
mkdir -p ~/.claude "${CLAUDE_CODE_TMPDIR:-/tmp/claude}" && { [ -f ~/.claude.json ] || echo '{}' > ~/.claude.json; }
```